**I can't find API keys, Members, or a Claude Code screen in the Claude Console since we moved to Claude Platform on AWS. Where did they go?**

Those three pages aren't available in the Claude Console for Claude Platform on AWS, and each job is handled somewhere else.

For API keys, go to the AWS Console and open **Claude Platform on AWS → API keys**. For membership, there is nothing to manage in the Claude Console, because AWS IAM controls who has access; a Members page doesn't apply. For Claude Code, the usage shows up on the general **Usage** page of the Claude Console. Signing in with the Admin role won't reveal the three pages, since Admin covers only what is available on this platform.